**Q: CSP `frame-src` error on a site embedded in my MCP App in Claude. Checklist?**

That error says Claude didn't allow the origin for this view of your app. Check three things:

1. The origin entry that you declared in `frameDomains` has an accepted form.
2. The `_meta` object is on the content item.
3. Claude allows origins for your kind of connector.

On the third point, a directory connector with a Verified listing loads a site only when the listing allows its origin. Community listings and local servers are blocked. A custom connector, one that a user added by URL, loads the site only after the user allows the origin in a conversation, and that option is available to a limited set of organizations and not in every conversation.